`ask your administrator to add the address ending in /gateway-sign-in/callback` is a hint that Claude Code shows while a developer in an Enterprise Admin Console organization signs in with the browser. It appears with a gateway, an Amazon Bedrock proxy, in-app Workforce Identity sign-in, or browser sign-in used in place of the `broker` flow. If the sign-in page says the redirect address isn't registered, the administrator registers the redirect URI for the terminal. When the sign-in flow is `broker`, the administrator adds the redirect URI for browser sign-in.